A data engineer had spent a week letting Claude Code respond to notifications from a connected server. One part of the experience broke, another felt clumsy, and she wanted to know where to report both and whether the current behavior was settled.

She was using the MCP events beta, announced on December 15, 2026, which lets Claude Code subscribe to events from Model Context Protocol (MCP) servers that offer them. Anthropic says the behavior is open to revision: "The beta may change as we learn from your feedback."

For reports, Anthropic asks users to open an issue on GitHub if something breaks or could work better. Both of her observations fit that request, the failure as something that broke and the clumsy part as something that could work better.